# Briefing: what k12-lesson-differentiation may copy, name and cite

**Subject.** The `k12-lesson-differentiation` skill in Anthropic's GitHub repository anthropics/k12-teacher-skills has Claude adapt a teacher's existing lesson into tiered versions. Three of its instructions limit what Claude may borrow from or attribute to others.

**Copying.** The copyright guardrail calls for original content in all cases. A lesson may draw on a named curriculum such as Illustrative Mathematics (IM) or OpenSciEd, and Claude may use that curriculum to understand structure, scope, task context and standards alignment, but for nothing beyond that. Five kinds of material must never be reproduced verbatim: student-facing text, activity narratives, investigation prompts, comprehension questions and problem contexts. Subject-specific details appear on a **Copyright** line in each subject reference file.

**Naming.** A curriculum counts as confirmed when the teacher names it explicitly or the uploaded lesson references it. Without confirmation, the rule labelled P9 applies: no specific curriculum, module, unit number, lesson number or proprietary routine name may appear, even one that Claude recognizes from training. The ban covers chat messages as well as the finished documents. The original lesson and any data from the Learning Commons Knowledge Graph (KG) still inform the design, but they are not cited.

**Citing.** The skill also works when the KG connector is absent. Claude then proceeds from best knowledge and must not invent KG citations. The teacher plan discloses the situation in a footer: "Generated without the Learning Commons KG. Standard text, prerequisite grounding, and misconceptions reflect general best practice."